**Finding out whether a failed plugin rollback took effect**

A server error during a rollback or promotion does not prove that members are still on the old version. A pipeline using the Claude Enterprise Plugins API can resend the same request safely, backing off between attempts until it reaches its own cap, and should fetch the plugin and check `served_version_id` before giving up. Temporary causes such as an unavailable content scan result usually explain a `503`, and one that keeps recurring calls for a different version or a support request. This is the handling for any `5xx` from `POST /v1/organizations/plugins/{plugin_id}`.